**Q: I assumed the Windsor.ai web analytics plugin for Claude only handles standard GA4 and Search Console reports. Is that all it does?**

No, it reaches further than that. Alongside Google Analytics 4 (GA4) and Google Search Console reporting, the Claude marketplace listing for Windsor.ai for Web Analytics names four more topics: AI assistant referral traffic, traffic drops, Core Web Vitals, and keyword rankings and backlinks. Several of these have a dedicated piece in the plugin. The /find-traffic-drop command looks for what caused a fall in sessions or organic clicks, /page-speed-check returns Core Web Vitals from PageSpeed Insights, and the seo-tools skill reads rankings, keywords and backlinks from Semrush, Ahrefs, SE Ranking and Serpstat.